**How does tres-rollup-rules talk to TRES Finance, and which casing do GraphQL variables take?**

All GraphQL in the tres-rollup-rules skill, part of the TRES Finance plugin for Claude Code, goes through the TRES Finance MCP connector. Queries run with the connector's `execute` tool, and the skill tells Claude to check a query with `validate_query` first when unsure about it. The casing rule is strict: every variable key and every nested input field must be camelCase and never snake_case. The skill's own examples are `internalAccountId` and `balanceFactor`. The requirement reaches into nested inputs as well as top-level variables, so the same style applies at every level of what is sent.